# Decision Guide: Which Thread Endpoint or Type Fits the Question

Developers using Managed Agents through the Claude API's beta sessions API can match a question about a session thread to an endpoint or a type. In the paths below, `{session_id}` stands for the session's identifier and `{thread_id}` for the identifier of a thread within it.

**Do you want one specific thread?** Call Get Session Thread, a GET request whose path ends at the thread identifier:

```
GET /v1/sessions/{session_id}/threads/{thread_id}
```

**Do you want a list of that thread's events?** Use List Session Thread Events. It keeps the same method and the same path, with `/events` added at the end:

```
GET /v1/sessions/{session_id}/threads/{thread_id}/events
```

**Are you writing code that handles a thread's status?** The relevant type is `BetaManagedAgentsSessionThreadStatus`. Its value is always one of `"running"`, `"idle"`, `"rescheduling"` or `"terminated"`, so a switch statement or a lookup table needs four entries.

**Is the question about timing?** Look to `BetaManagedAgentsSessionThreadStats`, the object that carries timing statistics for a session thread.

The last two names differ only in their endings, `Status` and `Stats`, which makes them easy to mistype. They are different kinds of thing: the status type is a single string chosen from four options, whereas the stats type is an object. Both endpoints above require the session identifier as well as the thread identifier, so keep the two values together.